Returning to a terminal long after logging in to the `ant` CLI, a developer might wonder whether the access token for the Claude API is still good. No separate refresh step is needed before a `curl` call. A token that has expired, or is close to expiring, gets refreshed first by the same command that prints it, `ant auth print-credentials --access-token`. Running that command inside each request's `Authorization` header repeats the check on every call.